A data analyst built a usage report that bundles proxy log lines by the session header Claude Code sends, `x-claude-code-session-id`. His company's proxy sits behind a Claude apps gateway, and the column he groups on is empty for every request.

The header never arrives. The Claude apps gateway doesn't pass the `x-claude-code-*` headers to any upstream, meaning any destination to which it forwards inference.

He can group requests by developer instead. An administrator sets `forward_user_identity: true` on the proxy's `provider: anthropic` upstream in `gateway.yaml`, which requires Claude Code v2.1.233 or later on the gateway and a `base_url` naming a proxy the company operates. Each request then carries `x-claude-gateway-user-id`, the developer's subject at the identity provider. When the provider supplied an email, it also carries `x-litellm-end-user-id` and `x-claude-gateway-user-email`.